A range of 1,000 to 10,000 iterations is typical for the Monte Carlo simulations in the Financial Modeling Suite for Claude, and the example request "Run a Monte Carlo simulation on this acquisition model with 5,000 iterations" falls within it. Besides the iteration count, a simulation needs a probability distribution for each uncertain variable and assumptions about how the variables correlate. The purpose is to model uncertainty in key inputs. Anthropic's claude-cookbooks repository publishes this capability in the skill named `creating-financial-models`.